Renée administers a shared build environment and wants Claude to halt when a round of tool calls touches generated files, so that she can look before it continues. Watching the terminal and interrupting by hand is unreliable.

A Claude Code `PostToolBatch` hook runs after all calls in a batch have resolved, and it can stop the agentic loop, the cycle of tool calls and model requests, before the next model call. The hook returns `decision: "block"` or `continue: false`:

```json
{
  "decision": "block",
  "reason": "Generated files were modified. Review them first."
}
```

The blocking message comes from the JSON `reason` or `stopReason`, or from stderr when the hook exits with code 2. Renée sees it as a warning in the transcript. The message also remains in the conversation, so Claude reads it when the conversation continues. The batch's tools have already run by then.